An owner who needs to send an email to everyone in a Claude government organization can get all the addresses from the organization admin portal. The list includes each user's email address apart from those belonging to deactivated users. To open it, go to the **Users** page and select the button at the top labeled **Copy user email addresses**.